**Which OAuth scope value do I need to run Claude requests at a client's expense and get a refresh token too?** *Agency here. Our clients have their own Claude organizations.*

Request both scopes, separated by a space:

```
scope=billing:attribution offline_access
```

In Claude Platform OAuth, `billing:attribution` creates a connection that lets you bill a customer's Claude organization for the Claude API requests that the customer directs you to make. It is valid alone, but then your app receives no refresh token. Adding `offline_access` gets you one. On a billing connection, `offline_access` may be sent only together with `billing:attribution`.

Before you commit client work to it, note that Claude Platform OAuth is a Beta Service. Endpoints, parameters, and behavior can change, and it might not be suitable for production use.